Letting government agencies begin using Claude without a large upfront commitment was a point Anthropic made about its government pricing on October 27, 2026. No minimum spend commitment binds the agencies, and they can pay for the usage they consume. Those terms are part of the agreement Anthropic announced that day with the General Services Administration (GSA), which also gave agencies 40% off Claude.